Exit codes of 0 or 2 are what a Claude Code hook script should return, and checking them is the first item listed for a hook that fails without any sign. The remaining two items are making sure error messages are written to stderr (`>&2`) and validating the JSON output structure. The plugin-dev toolkit gives this advice in the README for its hook-development scripts, under "Hook fails silently".